# Troubleshooting: a fallback credit retry returns an error

Applies to fallback credit on Claude Platform, a beta enabled by the header `fallback-credit-2026-07-01`. The feature bills a retry of a refused request on another model at cache read prices when that retry includes the refusal's credit token.

## The retry fails with a 400 error

The API rejected this retry. Most tokens redeem on the first try, so this is the less common path. In the Python SDK the error is raised as `anthropic.BadRequestError`. Respond with a simpler retry so the user is not left without an answer. If a continuation of the partial response failed, resend the original request with the token. If that fails too, resend it without the token, unless server tools have run.

## The retry fails with a 529 error about redemption being temporarily unavailable

Do not step down. This error keeps the token, and the SDK retries the request. A 400 is the only status that should move your code to a simpler attempt.

## The retry succeeded but was billed at the normal price

Check which attempt went through. The final step sends no token, which gives up the credit, and the request is charged at the normal price.

## The 400 error reached application code

This is the intended result when the refused response contains `server_tool_use` or `mcp_tool_use` blocks. Those blocks show that server tools have run, and a retry without a token would run them a second time. The recovery logic skips the tokenless attempt in that case and lets the error through. Your application can then display the cost, or ask for approval before the tools run again.